An in-house paralegal works with Claude in one window and the company's contract system in another, and he loses his place every time he jumps between them to pull up an agreement or move a request along. He would like to stay in one application.

LinkSquares offers a plugin on the Claude marketplace for that purpose. According to its listing, it brings contract lifecycle management and contract intelligence into Claude. In practice the listing spells out four activities: creating agreements, managing legal requests, searching the contract repository, and taking action on legal work, all "without switching applications." For the paralegal, that means the repository search and the follow-up on a request happen inside Claude once the plugin is added through the listing's "Add to Claude" link.